**Someone set Claude Tag up to do ongoing things in our channel before I joined. How do I find out what it's been told?**

Ask Claude. Claude Tag lists a channel's standing instructions on request. A standing instruction is one that was given once and keeps applying, such as trying to reproduce each new bug report in a channel where Respond automatically is on. A message like "@Claude, what standing instructions does this channel have?" gets you the list. Once you can see what is in place, you can change an instruction or stop one that the team no longer wants.